"Daily limit reached" is what a custom widget in Claude for iOS can display once it has asked Claude 30 times in a day on one device. The cap of 30 applies to each widget on each device. Separately, every answer the widget gets from Claude counts toward your plan's usage limits, as does making the widget or changing it. Custom widgets, which you ask Claude to build in a chat and then add to an iPhone or iPad Home Screen, are in beta on the Pro, Max, and Ultra plans.